**Q: My worry with AI pathology tools is that they're black boxes. With the Owkin connector in Claude, can I get the data behind an answer and find out what the model was trained on?**

Both are possible. For reproducibility, Claude can pull the underlying raw data from Owkin's Pathology Explorer so that you can verify it independently or analyze it downstream:

```
Export the breakdown of all cell types for patient TCGA-A2-A0YI-01Z-00-DX1.1CF2EC2D-C722-467F-8832-409B823E8D8F.svs in parquet format, so I can reproduce this analysis.
```

For transparency, Claude can query the model's technical specifications directly, including supported cell types and the pan-cancer training dataset. That lets you judge whether the model fits your research question:

```
Can you provide an overview of Owkin’s Pathology Explorer model and its capabilities?
```